In AI Fluency for Scientists (beta) on Claude Academy, each lesson takes 2 to 7 minutes. Most of the lessons are hands-on exercises that the learner carries out in Claude. The course also calls these short units modules, and a learner who completes one module every weekday finishes the whole course in about eight weeks.